Claude's pre-trained model can classify customer support tickets effectively with just a few dozen labeled examples, meaning tickets that are already tagged with the right category. Traditional machine learning (ML) processes require massive labeled datasets. The smaller requirement significantly reduces the time and cost of preparing data, which makes limited labeled training data a key indicator for choosing Claude over traditional ML for ticket classification.